Two lines of Python cover a mandatory piece of any Claude login. The first, `code_verifier = secrets.token_urlsafe(64)`, draws a random string. The second, `code_challenge = create_s256_code_challenge(code_verifier)`, computes its `S256` hash and needs `from authlib.oauth2.rfc7636 import create_s256_code_challenge` beforehand. The random string is the code verifier, the hash is the code challenge, and the mechanism is PKCE, short for Proof Key for Code Exchange. Sign in with Claude, in beta on Claude Platform, requires it with the `S256` method.